**Sorry if this is basic, but are "system card" and "system prompt" two names for the same Claude Fable 5.1 document?**

They sound alike, but they are separate documents with separate purposes.

The system prompt page shows the prompt that Claude Fable 5.1 uses on claude.ai and the Claude apps. Open it when you want to read that prompt: https://platform.claude.com/docs/en/release-notes/system-prompts/claude-fable-5-1

The system card reports safety evaluations and deployment decisions, and it covers Claude Mythos 5.1 as well as Claude Fable 5.1. Open it when your question is how the models were evaluated for safety or what was decided about deploying them: https://www.anthropic.com/claude-fable-5-1-mythos-5-1-system-card